**Avoiding a mistaken revert midway through a migration**

Three edits to sent history break preserved thinking on the same Claude API request, and one has just been repaired correctly. An end-to-end replay at this stage reports the same broken conversations as before, since the two remaining edits keep the number of dropped `thinking` blocks where it was. Concluding that the repair did nothing, and reverting it, would be an error. The full replay becomes informative only after all three edits are gone. Until then the evidence to read is the pair diff: `prefix_diff.py` run on the request pair where the conversation first broke.